`"user"` is the one `actor.type` value that Inference hooks (Claude Enterprise only) send to an AI security server today. Since `actor` is a union discriminated on `type`, other kinds may be added, and the server must ignore those that it doesn't know. A future kind of actor comes with a single guarantee, the presence of `type`. Labels follow the same rule: when a label's `type` is unrecognized, no other field is certain to be there.